**stderr and stdout in stdio MCP servers**

For a Model Context Protocol (MCP) server built on the local stdio transport, stderr (standard error) is the stream for log messages. The host application captures everything written there automatically. The stream to avoid is stdout (standard out): a local MCP server should not log messages to it, because doing so interferes with the operation of the protocol.